# The connection as the unit of preview in Claude Managed Agents

In Claude Managed Agents, a session is a stateful resource: its transcript persists until you delete it. Event deltas, the beta feature that previews agent output during generation, are scoped to something smaller, namely a single stream connection. Several rules follow that scope.

**The opt-in travels with the connection.** A client turns previews on by adding `event_deltas[]` to the stream it reads, repeating the parameter for each event type. If two clients read the same session and both want previews, both must ask. The permitted values are `agent.message` and `agent.thinking`. Anything else, or a list longer than 100 values, is rejected with a 400 error.

**The endpoint decides whose previews arrive.** Two streams take the parameter:

- `GET /v1/sessions/{session_id}/events/stream`, the session-level stream
- `GET /v1/sessions/{session_id}/threads/{thread_id}/stream`, a session thread stream

To preview a subagent's output, connect to the thread stream for that subagent and opt in there.

**The ordering guarantees are stated per connection.** A preview begins with an `event_start`, whose `event` object holds the `type` and `id` of the event to come, for example `agent.message` and `sevt_01abc...`. A given connection emits no more than one `event_start` for each `event_id`. The buffered event, meaning the complete one emitted after the model request finishes, carries the same `id` and is the last item that connection delivers for it.

**Retention terms apply to the feature as a whole.** Event deltas are not eligible for Zero Data Retention (ZDR). Self-hosted Managed Agents under Legacy ZDR are the sole exception.